**Q: I'm new to multi-model routing on the Claude API. If two models must share one system prompt, how do I give each one its own instructions?**

Append a message with `role: "system"` to the conversation and leave the top-level `system` and `tools` untouched. State in that message that these instructions replace the last model's. Use the same method for anything else that must change mid-conversation. An appended message leaves earlier content intact, whereas editing the top-level fields can fail the prefix check, which verifies that the conversation before a replayed `thinking` block is unchanged. Two limits apply. Some models, such as Claude Sonnet 5, do not accept mid-conversation system messages. Claude Sonnet 5.5 can also ignore them inside a tool loop, so for switches there, put labeled per-model instructions in the shared `system`.